Building a resubmission list after an asynchronous Claude batch requires telling apart requests that lapsed from requests that were canceled. The Message Batches API labels each kind differently in `result.result.type`. Requests to resubmit because they lapsed are typed `"expired"`, while cancellation is recorded as `"canceled"`, spelled with one l. The TypeScript snippet below gathers the `custom_id` values of each group separately.

```typescript
const toResubmit: string[] = [];
const wereCanceled: string[] = [];

for await (const result of await client.messages.batches.results(
  messageBatch.id,
)) {
  if (result.result.type === "expired") toResubmit.push(result.custom_id);
  if (result.result.type === "canceled") wereCanceled.push(result.custom_id);
}
```